The CA fingerprint list is what the engineer builds to audit a Claude Enterprise MCP tunnel's certificate authorities (CAs) after a leak. It starts with the printed fingerprint of each install of the tunnel, counting stopped installs and those that share a cluster or host. On Helm, each print uses that install's own name and cluster context; on Docker Compose, its own deployment directory. An added host uses the CA of its first host.